An engineer at a news publisher already pulls monthly Claude cost for each desk's claude.ai projects. The editors now ask how many tokens those projects consumed, and the engineer is tempted to estimate backward from the dollar figures.

There is a direct report for this. The Usage and Cost Analytics API has a usage endpoint, and it accepts the same parameters as the cost request: the same `starting_at` and `ending_at`, and the same group-by values, such as `claude_project_id` and `tags.claude_project[cost_code]` for a project tag with the key `cost_code`.

The parsing code needs a change. Where a cost row has `cost`, a row from the usage endpoint has `usage`. In the C# and Go SDKs, that means reading `Usage` where the code read `Cost`.

Either request can cover up to 31 days. Grouping by project or project tag is in beta and requires a Claude Enterprise organization with access to project tags.